**Write permissions of Claude's Microsoft 365 connector**

The connector is read-only by default. Its write tools, once enabled, use these permissions from the updated consent set:

- Mail.Send: send and forward email
- Mail.ReadWrite: create, update and delete drafts; move and label messages
- Calendars.ReadWrite: create, update, delete and respond to events
- Files.ReadWrite.All: create, update and delete OneDrive and SharePoint files and folders, with deleted items going to the recycle bin
- MailboxSettings.ReadWrite: manage categories, inbox rules and automatic replies
- ChatMessage.Send: send a Teams chat message
- ChannelMessage.Send: post or reply in a Teams channel
- Chat.Create: start a new chat